**Q: I skimmed a binder-gauntlet dossier and couldn't find a pharmacokinetics prediction for each sequence. I assume that's deliberate, because sequence isn't the main driver for something as small as a miniprotein?**

Yes, it is deliberate, and for the reason you give. The caveats in Anthropic's binder-gauntlet skill, kept in `references/honest-limits.md`, say: "Pharmacokinetics is determined mainly by size and format at this scale, not by sequence; no PK is predicted here beyond the format note." The scale in question is that of the de novo miniprotein binders the skill designs and checks. PK is short for pharmacokinetics, and the format note is the only place where the dossier goes into it. Expect no sequence-level PK prediction for the individual designs.